**Q: What's "How I Slackbot"?**

How I Slackbot is a company-wide channel at Salesforce where employees share skills, debugging tips and workflow tricks. It is public by default and, by the count of Slack Chief Product Officer Jaime DeLanghe, has thousands of members. A trick posted there from a sales process can end up reshaping an engineering process. Anthropic's article on how Slack builds human-agent teams uses it as a model for spreading adoption and recommends standing up a similar company-wide show-and-tell channel. The reasoning is that the fastest way to learn a new way of working is to watch a teammate do it.